`collection`, `key` and `data` are the fields of a `record` line in `files/_data.jsonl`, the content file in a Compliance API ZIP download of a Claude Data dashboard (`claude_dashboards`) or a Claude Motion film (`claude_motion`). Their format is specific to the app and can change without notice. Each line of the file is a JSON object with a `type`, and code that parses it should ignore any types and fields that it does not recognize.